**We still have some Windows 10 machines and deploy Claude Desktop with MSIX. Can I just copy a user's data to their new PC?**

Not straight away. For Claude Desktop on third-party (3P) installed on Windows with the MSIX installer, talk to your Anthropic representative before copying if either of these applies:

* One of the two devices, or both, runs a Windows build lower than 22000. Windows 10 falls in that range, so your machines qualify.
* The old device has a `Local\Claude-3p` or `Roaming\Claude-3p` folder inside this user folder:

```
C:\Users\<user>\AppData\Local\Packages\Claude_pzs8sxrjxfjjc\LocalCache
```

A single condition is enough. Look in that folder even when both PCs are on build 22000 or higher.